**Q: Model choice and effort level are final for our Claude API feature. Wording is the only knob left. What tool, and what does it need from us?**

Run `/claude-api hillclimb` with the goal "Cut latency". It tries different prompt wordings and tests them against your project's eval, the quality check that shows whether answers held up. That eval is the prerequisite, and it has to be runnable. If you have none, deal with that first: `/claude-api build-eval` builds one. When you raise this inside `/claude-api latency-optimize`, it first explains where wording can and can't shorten the wait in your code, then offers `hillclimb` once and carries on in the same session if you agree.